A robotics developer wants an AI client to call tools on a controller mounted on a greenhouse rover. The client cannot launch a program on the controller, and the controller has no web server. The only link is a proprietary channel that passes messages both ways.

The Model Context Protocol (MCP) can still be used here. In revision 2026-07-28, MCP is transport-agnostic: it can be implemented over any communication channel that supports bidirectional message exchange. Beyond the standard stdio and Streamable HTTP transports, clients and servers MAY implement custom transport mechanisms to suit their specific needs.

The developer first confirms that the channel carries messages in both directions, then implements a custom transport on the client and on the controller. That transport MUST preserve the JSON-RPC message format, the MCP message patterns, and the per-request metadata model.